A release engineer at a mobile games studio has several chores before Friday. One test passes and fails at random, a teammate's changes are split into a chain of pull requests, and the line of changes waiting to be merged needs attention. Her studio uses Mergify, and she asks whether one Claude marketplace plugin covers all of it from the command line.

The Mergify plugin, made by Mergify, offers skills for the Mergify CLI (its command-line interface) in five areas: merge queues, stacked pull requests, Test Insights, merge protections, and Mergify configuration. Each is managed directly from the terminal. Her unreliable test falls under Test Insights, which includes flaky tests and quarantine. The chain of changes falls under stacked pull requests, and the waiting line is the merge queue. Merge protections and Mergify configuration are covered by the same plugin if she needs to manage them later.